The `sandbox` block in Claude Code managed settings (the policy an organization deploys to developer machines) isn't dropped whole when one value inside it is invalid. That per-field handling requires Claude Code v2.1.283 or later; earlier versions drop every `sandbox` field except `credentials` when a value outside `credentials` is invalid. Within `sandbox.credentials`, a recoverable invalid entry is degraded to `mode: "deny"` with a warning, an unrecoverable entry is stripped, and valid entries stay enforced.